**Catching file rewrites that an `Edit|Write` hook misses**

A file can be rewritten by a `Bash` command or by a program running outside Claude Code. In either case, a `PostToolUse` hook whose matcher is `Edit|Write` stays silent, since that matcher filters on tool names and not on the file. When a hook has to respond to a particular file changing on disk regardless of the writer, the Claude Code event to use is `FileChanged`.